`docker/` is the baseline among the Claude Managed Agents self-hosted sandbox demos in Anthropic's claude-quickstarts repository, and it uses only the `ant` CLI. The host runs `ant beta:worker poll`, and each Docker container runs `ant beta:worker run`. One credential, the environment key, is used everywhere, including inside the containers. An agent can read its container's environment, so in this variant the containers protect the host but do not protect sessions from each other.